Among the video models that the QuickDesign skill documents, one is marked as niche and described as almost never the right choice for UGC (user-generated content) video. That model is Seedance 2.0 Image-to-Video. Its model card, found in the anthropics/claude-plugins-community repository on GitHub, gives it the slug `seedance-2.0-i2v`, puts it in the `video_generate` category, names fal or kie as the provider, and sets its status to `niche`.